Self-managed Bundles, those that Claude Tag manages for itself, sit outside the reach of the Claude Tag API (beta, Claude Enterprise organizations only). The API leaves them out of its Bundle list and returns `404` to requests for them. An example is a channel's own Bundle: Claude Tag creates it for the channel, and people change it in claude.ai.